Who wrote the text decides whether it can be relayed in the system role of a Claude Messages API conversation. A follow-up typed by the conversation's own end user qualifies (except on Claude Sonnet 5.5 and Claude Haiku 5.5, where it goes in a `text` block after the last `tool_result`). A fetched document, a tool's output, or any other third-party content does not, and must remain in `tool_result` blocks. This limit governs mid-conversation system messages, the `"role": "system"` entries in `messages` that are treated as coming from the application operator.